Moving an integration from the Messages API advisor server tool to Claude Managed Agents (beta) means dropping three options and changing how you read results. `max_uses`, `max_tokens`, and `caching` have no equivalent fields on the agent side, and you watch thread events for the advice because no `advisor_tool_result` block carries it. The agent-side feature is the `advisor` setting of the `multiagent` block, holding only `type` and `model`, and Amazon Bedrock does not make advisor models available.